**My gateway has two convenience features: it merges system messages to the top, and a `noTools` flag deletes the tool list. Safe with Claude's thinking blocks?**

Change both. Under preserved thinking, the Claude API verifies that what precedes a replayed `thinking` block is unchanged. Moving a `role: "system"` message into the top-level `system` field invalidates every thinking block in the conversation, so leave such messages exactly where the caller put them.

For the flag, never remove `tools`. Keep the array and switch tool use off like this:

```json
"tool_choice": {"type": "none"}
```

`tool_choice` isn't part of the compared prefix today, so changing it doesn't count as an edit.